Needing one undocumented field is no reason to give up the typed params struct in the Anthropic Go SDK for the Claude API. Fill in what the struct covers, then append the missing field as a request option on the same call. In this example, built on invented `Foo` types, the ID and the first name "John" are typed, and the last name "Doe" arrives through `option.WithJSONSet()`:

```go
params := FooNewParams{
	ID:   "id_xxxx",
	Data: FooNewParamsData{FirstName: anthropic.String("John")},
}
client.Foo.New(context.Background(), params, option.WithJSONSet("data.last_name", "Doe"))
```